A contractor named Tomás has inherited a React Native app for a yoga studio's live classes. The first setup call in the video code expects a token, and the previous developer left no note about what kind.

In the Zoom Meeting SDK React Native wrapper, that call is `initSDK` and the value it takes is `jwtToken`:

```
initSDK(jwtToken)
```

According to the Zoom plugin in Anthropic's knowledge-work-plugins repository (`partner-built/zoom-plugin`), `jwtToken` is a Meeting SDK JWT, and its purpose is SDK authorization. It is a separate credential from the ZAK token, which the wrapper takes as `zoomAccessToken` in `startMeeting` when a host starts a meeting. Tomás should supply a Meeting SDK JWT to `initSDK`, and the plugin's guidance is that such tokens are generated server-side only.